The Android Lifecycle Workflow is a document in the partner-built Zoom plugin, a Claude plugin for planning, building and debugging Zoom integrations that is kept in Anthropic's knowledge-work-plugins repository on GitHub. For Android apps that use the Zoom Meeting SDK, it sets out a core sequence of six steps:

1. App boot with a permissions precheck.
2. SDK initialization.
3. Authentication for SDK access.
4. A join/start meeting request.
5. In-meeting event handling.
6. Leaving or ending the meeting, with release and cleanup.